**We run Claude Opus 5, which doesn't have preserved thinking. I assume the "good standing" rule for thinking blocks can't affect us either. Correct?**

That assumption is wrong. You're right about the first half: preserved thinking, the feature that determines which earlier thinking blocks Claude can use when you send them back, doesn't list Claude Opus 5 as a supported model. Its Opus models are Claude Opus 5.6 and Claude Opus 5.5.

The good-standing rule has its own model list, and Claude Opus 5 is on it. On a request to Claude Opus 5, the API can drop a thinking block produced by another account that is no longer in good standing. The request doesn't fail, and Claude Opus 5 responds without that block's reasoning.